**Questions and Answers About the AdWhispr Ads Plugin for Claude**

*Could a chat message start spending ad money right away?*
The AdWhispr Ads listing in the Claude marketplace says that nothing spends until the user explicitly resumes a campaign. Each campaign the plugin creates starts out paused and passes through a preview-and-confirm step.

*What control does a user have after a campaign exists?*
Management happens in the conversation. A user can ask how ads are performing, change a budget, pause a campaign, or resume one.

*Is there a free way to try it, and are API keys needed?*
A free tier is included, and there are no API keys to manage.

*What is a reasonable first message?*
Two prompts are suggested in the listing. For research, it offers "Who has the best ads in my niche?" For execution, it offers "Launch a Google Search campaign for my store at $20/day." Under the listing's description of how campaigns are created, the campaign from that second prompt would begin paused.

*How does ad search work?*
AdWhispr searches ads semantically, which means by concept. A user can look for ads built around an idea such as "founder story" or "social proof".

*In what order do TikTok ads appear?*
When the plugin pulls a brand's TikTok ads, the proven winners come first.

*Does it help with keyword research?*
Yes. AdWhispr gets real data from Google Keyword Planner, and it can do so for any topic.